A surf school's lesson-scheduling agent, built on Claude Managed Agents, pulls swell forecasts from random sites and sometimes from the wrong coast. The owner wants two trusted forecast sites and results near the school, but the developer can't see where such settings belong.

In Claude Managed Agents, web search is on by default in the agent toolset, and its settings go on that toolset's `web_search` entry. Put `allowed_domains` there to include results only from the trusted sites, or `blocked_domains` to shut certain sites out, never both. Entries are bare domains with an optional path, like `example.com/blog`. The same entry accepts `user_location`, which localizes results, for instance `{"type": "approximate", "region": "California", "country": "US"}`.

In the Messages API these settings sit on the `web_search` tool in the request's `tools` instead. Managed Agents web search comes without `max_uses`, `citations` or `cache_control`.